**Asking for recording permission when a Zoom Windows app lacks it**

Raw screen share data in the Zoom Meeting SDK requires recording permission, so an app needs a way to test for it and request it. In the partner-built Zoom plugin's Windows example, kept in anthropics/knowledge-work-plugins, the test asks the meeting's recording controller, an `IMeetingRecordingController`, whether recording can start. When the answer is not `SDKERR_SUCCESS`, the code requests the privilege with `RequestLocalRecordingPrivilege()` and reports false to its caller. The test itself is the call `CanStartRecording(false, 0)`.

```cpp
SDKError err = g_recordController->CanStartRecording(false, 0);
if (err != SDKERR_SUCCESS) {
    g_recordController->RequestLocalRecordingPrivilege();
    return false;
}
```